Claude Desktop on 3P 20.24353.0 or later asks users to restart after these edits: changing `toolTimeoutSec` or another restart-requiring setting; adding the first server or removing the last; setting or removing an `ask` or `blocked` rule, or adding or removing a server having one; and removing a server or changing its `url` or `name` while `orgPluginSettings` is set or any server has such a rule. Servers that are built in, `stdio`, or `policy-only`, run helper scripts, or replace web search or Web Fetch also need restarts. Otherwise, adding, changing, or removing a remote managed MCP server applies at the next configuration check.